**Zoom plugin: workflows as skills**

The partner-built Zoom plugin for Claude, found in the GitHub repository anthropics/knowledge-work-plugins, implements its slash workflows as skills. According to the "Unreleased" entries in its changelog, the plugin's command-style workflows were converted into `SKILL.md`-based workflows under `skills/`. The README links each slash workflow to its own `SKILL.md` file. For instance, `/start`, which takes a Zoom app idea and routes it to the right product and build path, links to:

```
skills/start/SKILL.md
```